**One result per call per message (Claude API async tools)**

The one-result rule says a message can hold just one result for each tool call. It matters after an application discards a Claude response, such as an empty one or one that `max_tokens` cut off mid tool call. The last `user` message is then still at the end of `messages` and receives any new async result. If it has nothing for that call, the result is added, whether running or final. Other blocks remain untouched, including a wait call's answer.